"But the brewery already approved us last week," says the founder of a tasting-notes generator. The approval happened during a pilot that ran on a separate test app, and the production app can't charge the brewery for its Claude calls.

Linked billing, a beta feature of Claude Platform OAuth on the Claude API, tracks links per app. The connection status for the production app reads `not_connected`, which means the customer hasn't linked through this app. A user profile linked only through another of your apps, a test app included, isn't linked to this one.

The brewery has to link through the production app. Until it does, requests can bill only the tool's own organization:

```json
"billing_policy": { "bill_to": "self" }
```

Requests that send `billing_policy` need the beta header `user-profiles-billing-2026-10-01`.